The small test run passed, the sample list is written, and a mouse immunologist now wants to analyze her own sequencing files. She needs the full command. The nextflow-development skill in Anthropic's bio-research plugin gives one template for running an nf-core pipeline on real data, in Step 5:

```bash
nextflow run nf-core/<pipeline> \
    -r <version> \
    -profile docker \
    --input samplesheet.csv \
    --outdir results \
    --genome <genome> \
    -resume
```

Three placeholders change from project to project: the pipeline, its version and the genome. Her data is RNA-seq from mice, so she uses the rnaseq pipeline at the listed version 3.22.2 with GRCm39, the mouse genome:

```bash
nextflow run nf-core/rnaseq -r 3.22.2 -profile docker --input samplesheet.csv --outdir results --genome GRCm39 -resume
```

The run takes its samples from `samplesheet.csv` and writes its output under `results`.